**Creating, reading, updating and deleting sessions in a Zoom event**

Adding a session to a Zoom event means a POST to `/zoom_events/events/{eventId}/sessions` (`createEventSession`), and a GET on the same path lists the event's sessions (`getEventSessionList`). A single session is addressed at `/zoom_events/events/{eventId}/sessions/{sessionId}`: GET returns its information (`getEventSessionInfo`), PATCH updates it (`updateEventSession`) and DELETE removes it (`deleteEventSession`). These calls belong to the Zoom Events API's Sessions tag, whose 15 operations outnumber those of any other tag in the Zoom plugin for Claude's Events reference.